**Locating values in a listed spend limit increase request**

In the example 200 response from the Claude API's `GET /v1/organizations/spend_limit_increase_requests`, the value `"approved"` sits in `status`, `"daily"` sits in `period`, and `{"type": "decision"}` sits in `resolution`. Timestamps appear in `created_at` and `resolved_at`. User objects appear in `actor` and `resolved_by`, and the entry also carries `id` and `spend_summary`. The object holding all of these identifies itself through its `type` field as `"spend_limit_increase_request"`.